**Q: If part of a job is something I've never billed before, I assume the proposal-builder skill drops in a ballpark figure so the quote looks complete?**

A: It is told not to. When no comparable past job exists for a line, the skill in Anthropic's small-business plugin instructs Claude to leave a placeholder, say specifically what is needed and build the rest of the proposal around it:

```
Line 3 — Controls integration:  $______

I have no comparable for controls work in your history and no rate card entry.
Everything else is priced and ready. Give me a number for this line and the
proposal is done.
```

The skill calls that a five-second ask. A fabricated figure is one the owner has to notice, distrust and replace, and might not catch.